**Coming from other APIs, I went looking for an `attachments` argument on `messages.create` and found nothing. Where does an uploaded PDF go in a Claude request from Python?**

It goes inside the user message, as one of the content blocks. After `client.files.upload()` stores a PDF or text document in Claude's Files API, add a block of type `document` whose `source` names the file's ID:

```python
response = client.messages.create(
    model="claude-opus-5-6",
    max_tokens=16000,
    messages=[{
        "role": "user",
        "content": [
            {"type": "text", "text": "List the main risks in this report."},
            {
                "type": "document",
                "source": {"type": "file", "file_id": uploaded.id},
                "title": "Q4 Report",
                "citations": {"enabled": True}
            }
        ]
    }],
)
```

Here `uploaded` is the object that the upload call returned. Both `title` and `citations` are optional and can be dropped. The Files API needs no beta header with Python SDK 0.124.0 or later, and it isn't available on Amazon Bedrock or Google Vertex AI.